The Claude in Chrome side panel is one of the places where Claude Cowork can be used, and it is available on all paid plans: Pro, Max, Ultra, Team, and Enterprise. Claude in Chrome is the extension for a user's own Chrome browser. Enterprise plans carry an extra requirement, since an owner needs to enable two things, Claude in Chrome and Cowork in the cloud.